A developer building an Excel add-in tries to put a wide title banner across the top of an income sheet. He joins the cells first, then writes the text, and the script stops with an `InvalidArgument` error.

The 3-statement-model skill in Anthropic's anthropics/financial-services repository warns about exactly this Office JS pitfall. Calling `.merge()` and then setting `.values` on the merged range throws `InvalidArgument`, because the range still reports its pre-merge dimensions.

The skill's fix reverses the order. Write the value to the top-left cell alone, and only then merge and format the full range:

```js
ws.getRange("A1").values = [["INCOME STATEMENT"]];
const h = ws.getRange("A1:G1");
h.merge();
h.format.fill.color = "#1F4E79";
```

Here `A1` receives the text by itself, and `A1:G1` is merged afterward and filled with the dark blue `#1F4E79`.